**Azure Cosmos DB Assistant**

Azure Cosmos DB Assistant is a plugin that appears in the Claude plugin marketplace on claude.com. According to its listing, it is an "Expert assistant for Azure Cosmos DB". The same description names four areas that the plugin covers for that database: data modeling, query optimization, performance tuning, and best practices.